A finance-minded team lead tracks Claude Code costs in a spreadsheet and wants to cap individual developers and whole teams, ideally from a screen instead of a config file. The company runs the Claude apps gateway, a self-hosted service between Claude Code and its model provider.

The gateway supports per-user and per-group spend limits, and spend limits are the one thing its admin UI covers. Members of `admin.admin_groups` can manage them in Claude Desktop 4.23118.0 or later, when Claude Desktop is connected to the gateway. The lead needs membership in one of those groups and a new enough Claude Desktop.

Everything else stays outside that UI. Other gateway configuration lives in the YAML file, `gateway.yaml`, and changing it means redeploying the gateway.